**The quickstart `roll_dice` server has no sign-in**

The `roll_dice` server from the "Build your first MCP server for Claude" quickstart is a minimal JavaScript MCP server with one dice-rolling tool. It has no sign-in, so anyone who can reach it can call its tools. This request carries no credentials and still runs the tool:

```bash
curl -sS -X POST http://localhost:3000/mcp \
  -H 'Content-Type: application/json' \
  -H 'Accept: application/json, text/event-stream' \
  -d '{"jsonrpc":"2.0","id":3,"method":"tools/call","params":{"name":"roll_dice","arguments":{"sides":20,"count":3}}}'
```

Add authentication before real users connect to it as a connector in Claude.